# Worked example: isolating an invisible MCP App on a local server

Priya is building an MCP App, an interface that Claude Desktop renders for one of her MCP server's tool calls. The server runs on her Windows laptop and is listed in `claude_desktop_config.json`. The tool call appears in her chat, but her app does not.

She starts with Developer Mode: **Help > Troubleshooting**, then **Enable Developer Mode**. A **Developer** menu now sits in the menu bar, and `Ctrl+Shift+I` opens Developer Tools. A colleague on a Mac would press `Cmd+Option+I`.

Suspecting her server entry, she edits `claude_desktop_config.json` several times. After each edit she picks **Reload MCP Configuration** from the **Developer** menu, which applies the change without restarting Claude Desktop. She also rules out the two usual causes of an invisible app, a missing `app.connect()` call and a zero-height iframe.

With no cause found, she sets up a comparison. Her server runs locally and can also serve Streamable HTTP, so it qualifies for a second connection as a custom connector. She exposes it through a tunnel. Her company is on a Team plan, where, as on Enterprise, an Owner adds the connector for the organization, so she asks an Owner to add the tunnel's URL. She then turns the connector on in a chat and runs the same tool call over both connections.

Her test server has no sign-in, which means anyone able to reach that URL could call its tools. She shuts the tunnel down the moment the comparison is done and sends feedback with what she tried and saw.